An open-source maintainer shares automation scripts with contributors who clone the repository to different folders, and some of them use Claude Code on the web. His scripts need to find the project root and tell which kind of environment they are in.

Claude Code hooks, the shell commands it runs automatically on session events, have access to environment variables that answer both questions. `CLAUDE_PROJECT_DIR` holds the project root path. `CLAUDE_CODE_REMOTE` is true for web environments. A third variable, `CLAUDE_ENV_FILE`, is for SessionStart hooks, which fire when a session begins or resumes, and lets them persist variables.

His script can build its paths from `CLAUDE_PROJECT_DIR` and branch on `CLAUDE_CODE_REMOTE`. Standard environment variables from the user's shell are accessible to hooks as well.